When an organization on the Claude Team plan needs to pay with a different card, the change is up to someone with the Owner role. That Owner opens Organization settings and goes to Billing to update the payment method. Tax jurisdiction follows from the billing address, so the address on the account decides which jurisdiction applies to the organization's Team plan.